**I'm new to Claude Code in the Desktop app. Where do I approve a workflow, and where can I see it working afterward?**

A dynamic workflow is a JavaScript script that Claude writes to coordinate many subagents, and it runs in the background while your session stays responsive. In the Desktop app, you approve the run from a card that displays the workflow's name. Once it's going, look in the Background tasks side pane, which is where the progress view appears.

The Claude Code CLI presents approval differently: its prompt lists the planned phases along with options such as **Yes, run it** and **View raw script**.